**Q: Didn't threads delta streaming come with the Managed Agents event delta streaming release in June? I can't find it in my 2.47.0 build of the Anthropic Java SDK.**

They are separate additions. Version 2.47.0 (2026-06-30) added Managed Agents event delta streaming, while threads delta streaming arrived in version 2.50.0 of the Anthropic Java SDK, released on 2026-07-22. Version 2.50.0 added two other Managed Agents features at the same time: model effort and initial session events. Upgrading from 2.47.0 to 2.50.0 or later gives you all three, and any version below 2.50.0 predates them.